`sdk_host.bundle_id`, `sdk_host.button_name`, `sdk_host.text_length` and `sdk_host.point_count` are among the per-action attributes of Claude Code's `claude_code.host.mobile_simulator.action` OpenTelemetry event, which records Claude Desktop's iOS Simulator actions and requires v2.1.213 or later. On `launch` calls, `sdk_host.bundle_id` holds the app's bundle identifier, or `"invalid"` if validation fails. On `button` calls, `sdk_host.button_name` names the hardware button, for example `"HOME"`. On `text` calls, `sdk_host.text_length` gives the length of the text to type. On `touch_path` and `touch2_path` calls, `sdk_host.point_count` counts the gesture samples.